**Q: Parent org left centralized management. Which admins lost their roles? Can the Claude Compliance API tell me?**

Yes. Query `GET /v1/compliance/activities` for the activity type `parent_organization_centralized_management_unenrolled`, which is recorded when a parent organization is unenrolled from centralized management. Its `parent_organization_id` identifies the parent organization that was unenrolled. The `members` array lists the members whose parent-organization roles were revoked at unenrollment, which is the list you're after. That array is optional, so check that it's present before iterating over it. A filtered request looks like this:

```
GET /v1/compliance/activities?activity_types[]=parent_organization_centralized_management_unenrolled
```

The `activity_types[]` filter cannot be combined with `exclude_activity_types[]`.